**Certificates in "Rebuild without a backup", by type and host**

"Rebuild without a backup" restores certificates to a Docker Compose MCP tunnel's `data/` in Claude Enterprise according to what you use and where you are:

* A certificate authority (CA) that setup created calls for running setup with a new token on the first host.
* Your own CA is copied in on the first host.
* Your own server certificate is copied in on any host.
* An added host copies the certificate from the first host instead, unless you use your own server certificate.